`@anthropic-ai/claude-code` is the npm package for Claude Code. It fetches the native binary as a per-platform optional dependency, for example `@anthropic-ai/claude-code-darwin-arm64`. Until the package's postinstall step runs, the `claude` command is only a placeholder script; that step swaps the placeholder for the downloaded binary. Both parts have to happen. Skipping the download leaves the placeholder where it is, and skipping the postinstall step has the same result.